The Arctic Frost theme in Anthropic's theme-factory skill comes with a "Best Used For" list of five kinds of content: healthcare presentations, technology solutions, winter sports, clean tech, and pharmaceutical content. The theme, published in the anthropics/skills GitHub repository, is described as winter-inspired and as conveying clarity, precision, and professionalism.